Turning off the encryption key leaves Anthropic's accounts able to list and delete in your Google Cloud bucket, so it doesn't end their access. With customer-owned storage in the Enterprise Frontier Safeguards (EFS) beta, you remove the grants themselves through a targeted `terraform destroy`, once the Anthropic account team confirms that Anthropic has stopped using the bucket. A plan showing any addition or any change is wrong. So is one that destroys a resource of any type other than `google_storage_bucket_iam_member`.